The GitHub page, a bundle's page, and a workspace's or channel's own page in Claude Tag admin settings each offer the repositories that the Claude GitHub App's installations reach. As a result, a repository that no bundle holds yet can still be granted. There are two approaches: pick repositories for each place (such as a workspace or channel) on the GitHub page, or put them in a bundle, which gives a group of places the same set.